Setting `dangerouslyAllowBrowser` to `true` enabled use of the Claude API SDK in browsers. Anthropic added this support on August 22, 2024. The option went in the SDK instantiation, meaning the place in the code where the SDK is instantiated:

```
dangerouslyAllowBrowser: true
```

The support relied on a change to the API itself, which began returning CORS headers in its responses as part of the same release.